The order user, system, user is not valid in a Claude API `messages` array, while user, system, assistant is. An operator instruction inserted there has to end the array or be followed by an `assistant` turn. Looking backward, it needs a user message before it, or an `assistant` message ending in server-tool use, and index 0 is ruled out. These constraints govern mid-conversation system messages, a model-gated feature that unsupported models reject with a 400.

```typescript
messages: [
  { role: "user", content: "Summarize chapter one." },
  { role: "system", content: "Answer in bullet points." },
  { role: "assistant", content: "- The narrator arrives in town." },
  { role: "user", content: "Now chapter two." },
],
```